A passing **Test connection** says nothing about how an Inference hooks AI security server handles uploads, because that test sends no request for a file. Such requests begin only for Claude Enterprise organizations that turn on **Check files**, part of the beta file checks. From then on, each covered upload by a member is reported before the file is stored or reaches Claude, at the usual endpoint with the usual headers and signature, and one verdict decides it. This request is the file frame.